**I've been answering Claude's `wait` calls with "ok". Nothing complains, but is there something better to send?**

Nothing complains because the Claude API doesn't check that text. Anthropic does recommend wording for async tools that tells Claude how the wait ended, based on the message that carries your answer:

* It includes a late result (later output for an async call), running or final: `A result arrived.`
* It includes none, and a call is still running: `No news. The wait ended after {seconds} seconds.`
* It includes none, and no call is left running: `No call is running.`

Replace `{seconds}` with the whole seconds that you left the wait call unanswered, or `0` if you answered without holding it.

```json
{ "type": "tool_result", "tool_use_id": "toolu_02", "content": "No news. The wait ended after 45 seconds." }
```